**Can we ship the quickstart driver as is?**

*Someone on my team found a browser driver in Anthropic's claude-quickstarts repository and wants to deploy it. It's from Anthropic, so it's production-ready, yes?*

It isn't production code, so treat it as an example only. The driver lives in the `browser-toolset` folder of the claude-quickstarts repository and comes in Python and TypeScript versions. It controls Chromium through the Chrome DevTools Protocol (CDP). Its purpose is to show a driver, the component that operates the browser, for the beta browser toolset in Anthropic's Python and TypeScript SDKs. The recommended starting point for that toolset is a provider's driver, and writing your own is an advanced case.